**Claude Code events that accept every hook type**

`PermissionDenied`, `PostToolBatch`, `PostToolUse`, `PostToolUseFailure`, `PreToolUse`, `Stop`, `SubagentStop`, `TaskCompleted`, `TaskCreated`, `TeammateIdle`, `UserPromptExpansion` and `UserPromptSubmit` are the Claude Code hook events that support all five hook types. An event is a lifecycle point at which hooks run. On any of these twelve, a handler may be a `command`, `http`, `mcp_tool`, `prompt` (LLM evaluation) or `agent` (verifier with tool access) hook.